Lunch stops keep appearing one line too early in a travel planner's itinerary files. The developer read the number in Claude's request as the line that the new text should come before.

The request is the `insert` command of the Claude API's text editor tool (`str_replace_based_edit_tool`), which adds text at a specific location in a file. Its parameters are `command` (must be `insert`), `path`, `insert_line` and `insert_text`. The text goes after the line that `insert_line` names:

```json
{
  "command": "insert",
  "path": "lisbon_day2.txt",
  "insert_line": 6,
  "insert_text": "13:00 Lunch near the river\n"
}
```

Here the lunch entry follows line 6. A value of 0 means the beginning of the file, which suits a trip title or, in code, a module docstring. Numbered lines in the planner's `view` results are essential for using `insert_line` at precise locations.